Customer feedback that needs a fast two-sentence summary can be sent to the Claude API from Python as shown here.

```python
client = anthropic.Anthropic()
message = client.messages.create(
    model="claude-haiku-5-5",
    max_tokens=1024,
    output_config={"effort": "low"},
    messages=[{"role": "user", "content": "Summarize this customer feedback in 2 sentences: [feedback text]"}],
)
print(next(block.text for block in message.content if block.type == "text"))
```

The `print` call walks `message.content` and outputs the first block whose type is `"text"`. The token limit keeps space for thinking. Speed comes from the model, Claude Haiku 5.5, and from its cheapest and fastest effort level, `low`, where effort is the model's main speed and cost setting.